Capability in understanding and interpreting clinical documentation set one model apart when Carta Healthcare evaluated several, according to Hannah Glaser, its Applied AI Applications Manager, who said none of the others matched it. Glaser also explained, in an Anthropic article dated April 8, 2026, why the company turned to LLMs at all. It had begun years earlier with natural language processing (NLP) for automatic extraction of registry data, and that pattern recognition could not reproduce clinical judgment. The model Carta Healthcare chose was Claude.